**Claude Fable 5.2 costs twice as much as Opus 5.6 for input, so its cached reads must cost double too. Correct?**

They cost the same: $0.20 per million tokens. A prompt cache hit is the base input price times a model-specific multiplier, and the two cancel out here. Claude Fable 5.2 and Mythos 5.2 apply 0.025x to an $8 base, while Claude Opus 5.6 and 5.5 apply 0.05x to a $4 base. That price isn't universal, though. A hit costs $0.10 per million tokens on Claude Sonnet 5.6 and 5.5, and $0.25 on Claude Fable 5.1 and Mythos 5.1. Uncached input and output tokens still cost twice as much on Fable 5.2 as on Opus 5.6.